Two things can be missing from a machining time read out of Fusion: tool changes and a finish pass. Tool changes are added by multiplying the operation's tool-change count by `Tool change min` from the Plant context. A finish pass that the CAM setup leaves uncut is supplied by the calculated feature path and marked as such, while the roughing figure is labelled rough-only. The quote-build skill of Claude for Manufacturing makes the first correction in its CAM path because, it says, `getMachiningTime` ignores whatever tool-change time is passed to it.